**`VideoRenderElement_ACTIVE`**

`VideoRenderElement_ACTIVE` is the active speaker element in the Custom UI of the Zoom Meeting SDK for Windows. It follows the current speaker automatically and requires no subscription to a particular user. `Start()` begins it and `Stop()` pauses it. The partner-built Zoom plugin in anthropics/knowledge-work-plugins gives this pattern, where `pContainer` is the video container and `rect` is the element's position:

```cpp
IVideoRenderElement* pElement = nullptr;
pContainer->CreateVideoElement(&pElement, VideoRenderElement_ACTIVE);
IActiveVideoRenderElement* pActive = dynamic_cast<IActiveVideoRenderElement*>(pElement);
pActive->SetPos(rect);
pActive->Show();
pActive->Start();
```